**Confirming that an MCP edit tool really changed a document**

One way to check an edit tool on a Model Context Protocol (MCP) server is to read the document back right after editing it. A call to `edit_document` followed by a call to `read_doc_contents` shows whether the modification took effect. Workflows that span several tools can be verified like this, one call after another, in the MCP Inspector that comes with the Python MCP SDK.